**Enable artifact connectors** is a toggle under **Organization settings > Capabilities** in claude.ai (claude.ai/admin-settings/capabilities). It controls connector calls from artifacts, meaning the calls through MCP connectors that let a page published by Claude Code pull fresh data when someone opens it. Owners on Team and Enterprise plans manage it. The toggle is separate from the **Artifacts** toggle, which turns artifacts themselves on or off.